**Claude Tag can't reach our repo, and the GitHub org that owns it doesn't appear on the source control settings page at all. I also can't find an "Add organization" button.**

An organization missing from `claude.ai/admin-settings/source-control` means you need to install the GitHub App for it. The button for that sits beside the **GitHub** heading on the page. It's labeled **Add organization**, but until a GitHub account is connected it reads **Connect**, which likely explains why you couldn't spot it.

After installing, the organization that owns the repository should show **Connected** in the **GitHub** section. If it shows **Needs permissions**, a GitHub organization owner has to approve the install. This github.com install doesn't cover GitHub Enterprise Server repositories, which need a registered GHE host.